Sofia is a travel agent with thousands of messages in Gmail. She has asked Claude in Chrome, the Chrome extension, to scan for promotional emails, and now she is sitting on the Gmail tab, afraid that clicking away to check a client's flight will halt the scan.

She can go ahead and switch. Claude in Chrome keeps working in the background when she moves to other tabs, so the inbox scan continues while she looks up fares or answers a booking request elsewhere in the browser.

One condition applies: Chrome has to stay open. Changing tabs is fine, but the background work continues only as long as the browser is running, so Sofia leaves Chrome open until the list of flagged emails is ready for her review.